**Worked example: sizing Kai's reported workloads against analyst capacity**

This exercise applies simple arithmetic to figures in the claude.com case study of Kai, a cybersecurity startup that uses Claude as the analysis layer of its platform. The computed results are illustrations and were not reported by Kai.

**The baseline.** Damiano Bolzoni, Kai's co-founder and CTO, put a skilled security analyst's capacity at 10 to 20 thoroughly investigated vulnerabilities per day. His point was that Kai's customers had millions of findings waiting.

**Workload one.** The case study reports that Kai investigated and triaged 250 million vulnerabilities surfaced by enterprise scanners in 20 hours, eliminated 83% as benign, and triggered auto-remediation for the exploitable findings.

- At 20 per day, 250,000,000 ÷ 20 = 12,500,000 analyst-days.
- At 10 per day, 250,000,000 ÷ 10 = 25,000,000 analyst-days.

**Workload two.** For one Global 1000 company, the case study reports 2.5 million Software Composition Analysis (SCA) findings from 5,000 container images, processed in under an hour. Kai eliminated 99.5% as false positives, with true findings auto-remediated.

- At 20 per day, 2,500,000 ÷ 20 = 125,000 analyst-days.
- At 10 per day, 2,500,000 ÷ 10 = 250,000 analyst-days.

**A separate figure.** The case study also states that the triage Kai absorbed for that company saved roughly 3 million engineering and security hours annually. That number is annual and counts engineering hours as well as security hours, so it measures something different from the analyst-day results computed above.